Tomás keeps a searchable library of spreadsheets and slides generated in his consulting firm's Claude chats, fed by the Compliance API. His November 2026 export has holes, and the logs show 400 errors with the text `Invalid claude_gen_file_id format`. He expects to rewrite his downloader.

No rewrite is needed. The errors came from a bug that lasted until December 11, 2026, in which the generated-file download and metadata endpoints rejected IDs starting with `claude_file_`. Integrations that send these IDs to the file endpoints don't have to change. Recovery depends on what Tomás kept. If his logs hold the rejected IDs, he retries them, since the endpoints now accept every ID in a chat message's `generated_files` array. If the IDs are gone, he exports the chats again and downloads whichever files his library is missing.